**Q: Legacy service, older Claude model, `budget_tokens` 4096, `max_tokens` 4096. Why the 400? They match.**

Matching is the problem. On older Claude models that still accept `budget_tokens` (the token cap on thinking), the value must be strictly less than `max_tokens`. A budget equal to `max_tokens` fails with a 400, and so does a larger one. Either raise `max_tokens` above 4096 or lower `budget_tokens` below 4096.

This rule covers only those older models. If the service later moves to Opus 4.7, Opus 4.8, Claude Opus 5, Claude Opus 5.5, Claude Opus 5.6, Claude Sonnet 5.6 or Fable 5, 5.1 or 5.2, the Claude API rejects `budget_tokens` itself with a 400, and the replacement is `thinking: {type: "adaptive"}`.